# Design note: fault isolation for listeners in the Claude Agent SDK email-agent demo

The email-agent demo in anthropics/claude-agent-sdk-demos runs TypeScript listeners, scripts that respond to email or scheduled events. Its design contains errors at three levels.

**At load time.** Each file is imported dynamically and checked for its two required exports:

```typescript
try {
  const module = await import(filePath);
  if (!module.config || !module.handler) {
    console.error(`Invalid listener ${filename}: missing config or handler`);
    return;
  }
  // Load listener...
} catch (error) {
  console.error(`Failed to load ${filename}:`, error);
}
```

An incomplete file is skipped, an import failure is logged, and the remaining listeners go on loading.

**At run time.** `ListenersManager.checkEvent()` guards every handler call:

```typescript
try {
  const context = this.createContext(listener.config);
  await listener.handler(data, context);
} catch (error) {
  console.error(`Listener ${id} failed:`, error);
}
```

One throwing handler therefore neither blocks the other listeners nor fails the entire email sync.

**Inside the handler.** The manager's catch block only writes to the console. Handlers are expected to wrap their own context calls, such as `context.archiveEmail(email.messageId)`, in try-catch, where they can log the error and inform the user with `context.notify("Failed to archive email", { priority: "low" })`.

**What the design leaves for later.** Several tools that would help with diagnosis are listed only as future enhancements: execution history and logs, analytics on trigger counts and execution times, a testing or simulation mode, and rate limiting for high-frequency events. The same list holds listener categories, conditional chaining in which one listener triggers another, a user-level management UI, templates or a marketplace, multi-condition AND/OR filters and custom event types.